**Limiting what a subagent can use (Claude Agent SDK, TypeScript)**

A subagent defined without any tool list gets the full set of tools available to subagents. To narrow that set, for example so a documentation reviewer can analyze files but not modify them, list the permitted names in the `tools` array of its `AgentDefinition`. That list does not pre-approve anything. In the snippet below, auto-approval comes from the separate `allowedTools` option of `query()`, while `tools` restricts the agent's tool set.

```typescript
options: {
  allowedTools: ["Read", "Grep", "Agent"],
  agents: {
    "doc-reviewer": {
      description: "Reviews documentation.",
      prompt: "You review documentation files.",
      tools: ["Read", "Grep"]
    }
  }
}
```